**The Claude Agent SDK owns my history, so I can swap the system prompt whenever I like without hurting thinking blocks. Correct?**

That goes too far. With the Claude Agent SDK managing history, you have nothing to change for the prefix check only while the system prompt you give the SDK stays the same.

The prefix check runs on requests that return thinking blocks to models with preserved thinking, such as Claude Sonnet 5.6 or Claude Opus 5.5. It compares each block's prefix, meaning `system`, `tools`, and every earlier message. The system prompt is part of that prefix, so changing it partway through a conversation makes the existing thinking invalid. The request then fails the check, which might or might not produce a 400 error depending on the model.